**Reading with `increase_requests()` in the Anthropic Rust SDK**

`client.beta().organization().spend_limits().increase_requests()` is the beta resource in the Anthropic Rust SDK for spend limit increase requests. Two of its methods read them. `retrieve(IncreaseRequestRetrieveParams)` calls `GET /v1/organizations/spend_limit_increase_requests/{spend_limit_increase_request_id}` and returns a single `BetaSpendLimitIncreaseRequest`. `list(IncreaseRequestListParams)` calls `GET /v1/organizations/spend_limit_increase_requests` and returns `Page<BetaSpendLimitIncreaseRequest>`. Both types are what the caller receives after awaiting.

```rust
// params: IncreaseRequestListParams
let requests = client
    .beta()
    .organization()
    .spend_limits()
    .increase_requests()
    .list(params)
    .await; // Page<BetaSpendLimitIncreaseRequest>
```